**Q: A blog post I saved says SSE is the standard way to hook up a remote MCP server in Claude Code. Still true?**

No. SSE, short for Server-Sent Events, is now a deprecated transport for remote MCP (Model Context Protocol) servers in Claude Code. Where a service offers an HTTP server, use that instead. HTTP is the recommended option for remote servers and the most widely supported transport for cloud-based services:

```bash
claude mcp add --transport http notion https://mcp.notion.com/mcp
```

Deprecated does not mean unusable. Some services still expose only an SSE endpoint, and Claude Code can connect to those. Treat SSE as the option for cases where HTTP isn't available.